A trial participant who is not following the study intervention first gets a discussion with the investigator, an assessment of what is getting in the way, and education and support. Discontinuation from the study, handled under protocol Section 7, comes up for consideration if the non-compliance is persistent. Alongside this, each visit includes a record of compliance and a review of it with the participant, and reasons for non-compliance are written down. This procedure is what the clinical-trial-protocol skill, in Anthropic's GitHub repository anthropics/healthcare, has Claude write into protocol Section 6.5.